**Why an agent knows its decisions but not its earlier wording**

After its history has been condensed, a long-running agent on the Claude API may still know what it is trying to do, what it decided and what it discovered, yet lack the order of steps it took and the precise phrasing of past turns. A particular number may be gone as well. The prompt used for summarizing determines which details make it through. This pattern of kept and lost information is characteristic of a compaction summary.